Before sending a renovation bid to a client, a contractor named Hollis notices that the pages of the PDF are in the wrong order, one sentence needs fixing, and a few spots deserve margin notes.

Adobe for Claude, Adobe's plugin in the Claude marketplace, covers this kind of work under its capability to create, review, and refine PDFs. Its listing names six actions: turning designs into shareable PDFs, organizing pages, editing content, redacting sensitive information, adding annotations, and reviewing documents in an interactive viewer. Hollis needs three of them for his fixes. He describes the page order he wants, the sentence to correct and the notes to add, and he can then review the document in the interactive viewer. Had the bid begun as a design, the same plugin could have turned it into a shareable PDF.